Claude Skills require the code execution tool to be enabled, so any request that uses a Skill must include it. Skills are packages of instructions, code and resources, and Claude uses code execution to create the files they produce. The Claude Cookbook example from October 14, 2025 shows this in the Python SDK through the beta API:

```python
response = client.beta.messages.create(
    model="claude-sonnet-4-6",
    max_tokens=4096,
    container={
        "skills": [
            {"type": "anthropic", "skill_id": "xlsx", "version": "latest"}
        ]
    },
    tools=[{"type": "code_execution_20250825", "name": "code_execution"}],
    messages=[{"role": "user", "content": "Create an Excel file..."}],
    betas=["code-execution-2025-08-25", "files-api-2025-04-14", "skills-2025-10-02"]
)
```